**An older comment outlives a settings change**

Some organizations cannot save attestation comments in claude.ai because of their data-handling settings. Comments written before those settings applied are not removed; each stays with its attestation, hidden by the Security posture page. A save on such an attestation can bring up "This control's attestation has a comment that this page no longer shows for your organization." Its text directs you to the Anthropic account team ahead of any clearing.